Genre tags have one right answer, but playlist descriptions do not. A developer testing both features of a Claude-powered music app gets stuck trying to give every test case the same kind of reference value.

In the build-eval workflow for Claude apps, most cases carry an `expected` field alongside the input, and the grading method decides what goes in it. It is not always a ground-truth answer.

- A programmatic check, such as an exact match on a genre label, stores the literal target, for example `jazz`.
- A pairwise comparison, where a judge picks the better of two descriptions, stores the baseline response to compare against.
- A pointwise rubric, where a judge scores one description alone, might store the rubric text written for that particular case.

The developer therefore chooses the grader for each feature first and lets the shape of `expected` follow from that choice.